**Keeping server, images and sandbox values in agreement**

Three things must point at the same release before self-hosted Claude Managed Agents sandboxes on GKE leave Agent Sandbox `v1alpha1` for `v1beta1`: the running server, the archive and pushed images you work from, and every environment's sandbox settings. That release is the latest one, and the server gets there first. For the settings, compare whatever `image.tag` or `image.references` holds against the server's release, and drop a `gke.sandboxAPIVersion` entry where one exists. Both edits happen in each environment's `cma-values.yaml`.